Specify it up front, then audit the result: that is the two-part habit Claude Academy recommends for one area of AI-built interfaces. The habit is needed because AI, left to its defaults, does not handle this area correctly. The area is accessibility, and the advice comes from the lesson "Discernment for user experience" in the "AI Fluency for Builders" course. Stating the requirement does not replace the audit, since the course asks builders to do both.